Lucía has written a practice exam essay and a draft memo for her second-year courses. She wants the essay graded, and she wants to learn what is weak in the memo while keeping every sentence her own.

Anthropic's Claude for Legal repository covers both in its law-student plugin. For the essay, she runs `/law-student:irac-practice`. It grades an essay written in IRAC form (issue, rule, application, conclusion) on four things: structure, issues, rules and analysis.

The memo goes to a different command:

```
/law-student:legal-writing
```

This one gives structural feedback on the student's writing and never rewrites it. Lucía therefore receives comments on how the memo is built and makes the revisions herself. A student hoping for a rewritten draft will not get one from this command.